**Q: The EFS terms turned out not to be open to our company (the portal offers Set up organizations). Was applying through our vendor wasted effort?**

Not necessarily. **You're approved** with **Set up organizations** in Anthropic's Verification Portal means that the terms for Enterprise Frontier Safeguards (EFS, in beta) are closed to your company, but the approval has a second benefit. The data retention exemption is still available through your vendor, as long as Legacy ZDR (legacy zero data retention) applies. With it, Covered Models, the models that require data retention, run under the vendor's Legacy ZDR.

The vendor must have Legacy ZDR and have completed its own steps with Anthropic. Tell it that you're approved; the exemption applies once it moves your requests. For EFS, click **Contact support**.